Moving a workload from the Claude API to Claude Platform on AWS, Amazon Bedrock or Microsoft Foundry doesn't change the release stage of application-triggered conversation summaries: each of these platforms offers them as a beta. Claude Models on Google Cloud does the same in both of its forms, Anthropic managed and Google managed. The feature in question is on-demand compaction, and its beta identifier is `compact-2026-09-04`.